# Recipe: Turning Thread Messages into a "Who Told Whom" Log

Claude Managed Agents (beta) lets a coordinator agent delegate to subagents inside one session. Every agent runs in a thread with its own event stream, and the session-level stream is the coordinator's primary thread. This recipe reduces cross-thread messages to `(sender, recipient, content)` rows.

**Ingredients.** Two events carry the messages:

- `agent.thread_message_sent` has `to_session_thread_id`, `to_agent_name` and `content`.
- `agent.thread_message_received` has `from_session_thread_id`, `from_agent_name` and `content`.

Each payload names only the other party. The remaining party is the thread whose stream delivered the event, because the event names take that thread's viewpoint rather than the coordinator's.

**Method.** Pass the ID of the stream's own thread into the function. This plain Python helper takes the event name and its payload:

```python
def to_row(stream_thread_id, event_name, payload):
    if event_name == "agent.thread_message_sent":
        return (stream_thread_id, payload["to_session_thread_id"], payload["content"])
    if event_name == "agent.thread_message_received":
        return (payload["from_session_thread_id"], stream_thread_id, payload["content"])
    return None
```

**Labels.** Build a lookup of names from `session.thread_created`, which the session stream emits for each new thread with `session_thread_id`, `agent_name` and `workflow_run_id`. The last field holds a run's ID when the thread belongs to a dynamic workflow run and is `null` otherwise, so it can group rows by run.

**Watch for duplicates.** A delegated task is visible twice when both streams are read: as `_sent` on the primary stream and as `_received` on the child's stream. The helper yields the same row for both, which makes the pair easy to collapse.

**Avoid shortcuts.** Labeling every `_received` row as a finished subagent fails on child streams, where that event can be the incoming task. The reading "an agent sent the coordinator a report or question" holds on the primary stream alone, as does "`_sent` is the coordinator's task or follow-up."